**Q: After moving to Claude Code 2.1.90, my scripted runs vanished from the resume list. What happened, and what else shifted in that release?**

That was a deliberate change. Claude Code 2.1.90 changed the `--resume` picker so that it no longer shows sessions created by `claude -p` or by SDK invocations.

Two permission-related changes came in the same release. The `.husky` directory was added to the protected directories in acceptEdits mode. And two commands, `Get-DnsClientCache` and `ipconfig /displaydns`, were removed from auto-allow, with DNS cache privacy given as the reason, so they are no longer allowed automatically.